**Limiting Claude Code's actions across an organization**

When a company rolls out Claude Code, it needs to define what the tool can and cannot do in its environment. Reviewing security settings comes after a deployment option has been chosen and access has been configured for the team. The mechanism for controlling what Claude Code may do is a set of permission rules, which administrators place in managed settings.